On a crowded floor plan a machine can be overlooked without anyone noticing, which is why Claude is told to open with a count such as "I read 23 machines and 4 unlabeled shapes, in 5 areas." One table per area follows, and beyond about 12 machines the user's yes is taken a zone at a time. A layout stays limited to one floor, and drawing density follows the *Dense floors* rules. These instructions govern busy drawings in the floor view of the daily-production-report skill in Anthropic's Claude for Manufacturing plugin.